**Q: Someone in my Zoom webinar audience wants to speak for a moment. Is there a way to let them talk without turning them into a full presenter?**

There is. Per the Meeting SDK webinars reference in the Zoom plugin for Claude, in Anthropic's knowledge-work-plugins repository, the Web SDK's webinar client from `client.getWebinarClient()` has `allowAttendeeTalk(userId)` for a temporary unmute and `disallowAttendeeTalk(userId)` to revoke it. The other route is `promoteAttendee(userId)`, which makes the attendee a panelist and allows video and audio; `demoteAttendee(userId)` returns them to attendee. All of these calls are host only.

```javascript
// Web SDK (host only)
const webinarClient = client.getWebinarClient();

await webinarClient.promoteAttendee(userId);
await webinarClient.demoteAttendee(userId);

await webinarClient.allowAttendeeTalk(userId);
await webinarClient.disallowAttendeeTalk(userId);
```